Escape, Tab, and F6 handle movement anywhere in a Claude Docs doc. Escape leaves the text. Tab or Shift+Tab moves between the title and the body. F6 moves to the formatting toolbar, or to the actions of the block the cursor is in. That last move has two alternatives on each platform: Cmd+F6 or Option+F10 on Mac, and Ctrl+F6 or Alt+F10 on Windows.